The Lenient Mode decision table, part of the default policy in the Prior Authorization Review Skill's `rubric.md` (Anthropic's anthropics/healthcare GitHub repository), contains just one row whose action is APPROVE. That row applies when all required criteria are rated MET, and the reason it gives is "Clinical evidence supports medical necessity". None of the table's other rows, which cover matters such as invalid codes or unmet criteria, lists APPROVE as its action. An APPROVE result is still a draft recommendation that appropriate professionals must review and confirm.